**Can I filter chats by `project_ids[]` alone?**

*A classic project returns 409 on delete because chats are attached. I want to list them, but I only have the project ID. Claude Enterprise Compliance API.*

The `project_ids[]` filter needs at least one `user_ids[]` value next to it, so fetch user IDs from List organization users first. Then list the project's chats and delete each one:

```
GET /v1/compliance/apps/chats?user_ids[]={user_id}&project_ids[]={project_id}
DELETE /v1/compliance/apps/chats/{claude_chat_id}
```

Chat deletes are permanent and require the `delete:compliance_user_data` scope. For a chat you want to keep, move it out of the project in claude.ai instead of deleting it. When no chats remain attached, retry Delete project.